**Q: I want to stop Claude from pulling sign-in codes out of our employees' connected apps. How do I do it, and will people be locked out of sites afterwards?**

On a Team or Enterprise plan, go to **Organization settings > Capabilities** and turn **One-time sign-in codes** off. The setting applies to everyone in your organization, and it covers passcodes too.

With the setting off, users can still type a sign-in code themselves, but Claude can't find a passcode for them to approve. A change in either direction can take up to an hour to reach a Claude desktop app that's already running. On Enterprise plans, keeping the setting off past January 19, 2027 requires clicking **Keep disabled** under it before January 18.